On the fourth attempt at fixing how her eval script records conversations, the developer of a Claude-based chess-coaching app wants a yes-or-no answer about the format. She has no need for charts and tables yet.

The claude-api skill's full report builder has a flag for this case:

```bash
build-report.mjs <flow> --check
```

With `--check`, the builder runs only the trace lint, a check on the saved conversation files, and skips rendering. It tests whether the runner's trace writer emits the format that the viewer's Transcripts tab needs. A wrong format would otherwise surface there as one giant blob, missing turns or raw `tool_use` JSON. The flag belongs to `build-report.mjs`, the full builder. She edits the trace writer, runs the check, and repeats. Once the traces are right, she runs the builder without the flag to produce `report.html`.